Three subsidiaries share one LLM gateway at Hana's media group. The gateway forwards requests to the model provider, and it insists that every request carry an extra HTTP header saying which subsidiary sent it. Hana, who supports the developers, has been sketching a small local proxy to stamp that header onto Claude Code's traffic.

Claude Code can do this without the proxy. The environment variable `ANTHROPIC_CUSTOM_HEADERS` adds extra HTTP headers to every API request. It is meant for gateways that require a tenant or routing header on every request, which is Hana's case.

She includes it with the rest of the gateway configuration, alongside `ANTHROPIC_BASE_URL` and a credential, whether she delivers that through managed settings or developers set the values themselves. Most rollouts, with no such header requirement, leave it out.